Employees who see AI as a threat, or who find new workflows disruptive, can leave an AI pilot with resistance and gaps in adoption. Bringing them into pilot design early is one response. Others are hands-on training aimed at confidence instead of only feature explanations, recognition for early adopters who turn into internal advocates, and organization-wide sharing of any better method a team member finds. Anthropic recommends these steps in its Enterprise AI Transformation Guide.